Oksana builds internal tooling for a design agency. She would like a returning agent session to land on the same machine it used a minute ago, and her first idea is to label each machine with the session's ID and look it up later.

According to the Vercel self-hosted sandbox quickstart in `anthropics/claude-quickstarts`, that lookup is not available: Vercel Sandbox has no tag API and no get-by-name API. Reusing a sandbox across webhook deliveries therefore needs external state, a record kept somewhere else of which sandbox belongs to which session. The quickstart keeps that record in a Vercel KV store, which is optional. When one is attached, with `KV_REST_API_URL` and `KV_REST_API_TOKEN` set, the webhook function stores `session_id → sandbox_id` there. Without KV, every delivery creates a fresh sandbox.